**Q: I hooked my Google Calendar up to my claude.ai account, and I've let Claude use it in our team's Slack channel. Can my teammates now ask Claude to look at my calendar too?**

No. In Claude Tag, which is Claude working in Slack, the tools you add to your own claude.ai account, such as a calendar or email, are called personal connectors, and other people in the channel can't use them. Claude uses your personal connectors only while working on a request you made yourself, even in a shared channel. Your teammates can still read whatever Claude posts to the thread from your task, but their own requests can't control or call on your calendar.